**Budgeting for a search: the evaluations may be the smaller line**

An estimate that counts only evaluation runs would have covered $179 USD and missed another $228 USD that the searching process itself used. What the spending bought was a monthly agent bill near $470 USD instead of roughly $1,350 USD at 10,000 conversations, or $0.047 rather than $0.135 USD per task for the agent's tokens only. The numbers describe Anthropic's first tau2-bench retail search, Claude Opus 5 to Claude Sonnet 5, run by the Claude API skill's `hillclimb` command.